An engineer building a migration agent on the Claude Agent SDK wants the cached copy of his main conversation to last a long time, while the short-lived helper agents it spawns need no such thing. He wonders whether one lifetime must cover everything.

It does not have to. Claude Code sorts requests into two buckets for the prompt cache's TTL, the time an entry stays alive. The main conversation bucket holds his own turns plus the helpers Claude Code runs inline with them. Requests made outside that conversation, such as subagents, fall in a second bucket with its own control.

He sets the main bucket with `CLAUDE_CODE_PROMPT_CACHE_TTL` or the `promptCacheTtl` setting, and the other with `CLAUDE_CODE_SUBAGENT_PROMPT_CACHE_TTL` or `subagentPromptCacheTtl`. Each accepts `5m` or `1h`. One-hour cache writes are billed at a higher rate than 5-minute writes.